When an MCP tool author reuses a property definition through `$ref`, or composes or extends a JSON Schema, the property's HTTP header mapping comes along with it. No JSON Pointer or property path has to connect header to property, and no synchronization logic has to keep two structures consistent, both of which an external metadata structure would have needed. The behavior results from embedding the `x-mcp-header` annotation in the property definition, as designed in SEP-2243 (Streamable HTTP header standardization, created 2026-02-04). The current MCP specification, not this historical record, carries the authoritative rules.